# Self-test: true or false on Voyage AI embedding models

These statements concern Voyage AI by MongoDB, whose embedding models convert content into numerical vectors and can be used alongside Claude.

**1. `voyage-4-nano` can be requested through the Atlas Embedding and Reranking API.**
False. It is an open-weight model with an Apache 2.0 license, downloaded from Hugging Face and run by you. It has a 32,000-token context length and defaults to 2048 dimensions, with 256, 512, and 1024 as alternatives.

**2. `voyage-3.5` is the previous generation of `voyage-4-large`.**
False. `voyage-3.5` came before `voyage-4`. The other pairs are `voyage-3-large` before `voyage-4-large`, `voyage-3.5-lite` before `voyage-4-lite`, and `voyage-code-3` before `voyage-code-4`. These four older models all have a 32,000-token context length and a default of 1024 dimensions, with 256, 512, or 2048 available.

**3. A coding agent that searches a repository has a purpose-built model in the latest generation.**
True. `voyage-code-4` is optimized for code retrieval and agentic coding applications. Its context length is 32,000 tokens, and its dimensions are 1024 (default), 256, 512, or 2048.

**4. `voyage-context-4` always accepts 120,000 tokens.**
False. That limit requires `enable_auto_chunking` set to `true`. Without it, all inputs combined are limited to 32,000 tokens. The same condition governs `voyage-context-3`.

**5. One Voyage AI model can embed a mix of text, images, and video.**
True. `voyage-multimodal-3.5` vectorizes interleaved text, images, and videos, and it is described as the first production-grade video embedding model. Call it with `multimodal_embed()`. It has a 32,000-token context length and dimensions of 1024 (default), 256, 512, or 2048.